On a heritage steam railway's website, visitors type things like "a couple of us for the noon departure." The booking backend declares `passengers: int` and multiplies it by the fare. To cope with surprises, the developer has started a lookup table that turns number words into digits.

The surprises come from running the tool without strict mode, where Claude might supply `passengers: "two"` or `passengers: "2"`. Both are strings, and neither is what the fare code expects.

Strict tool use on the Claude API addresses the cause. With `strict: true` on the booking tool's definition and a supported model such as claude-sonnet-5-6, the response contains `passengers: 2`, a value of the type that the schema asks for. This type-safety guarantee holds when the response's stop reason is `tool_use`, so the railway's code should check for that before it sells tickets.